Before writing onboarding guides, the IT group at a video editing app must decide whether to cover editors, terminals or both, and whether anyone runs Claude Code away from a local setup. Two fields in each Claude Code Analytics API record answer this. `terminal_type` names the terminal or environment in which Claude Code ran, with values such as `vscode`, `iTerm.app` and `tmux`. `is_remote` is a boolean: `true` marks remote Claude Code sessions and `false` marks local ones. A Python tally over the parsed response shows the split:

```python
from collections import Counter

usage = Counter()
for r in response["data"]:
    usage[(r["terminal_type"], r["is_remote"])] += r["core_metrics"]["num_sessions"]
```

The three terminal names are examples, so the tally should accept other strings. The endpoint is `/v1/organizations/usage_report/claude_code`, and it requires Admin API credentials.